After prototyping a research agent in a Jupyter notebook, a consultant keeps pasting the same setup cells into every new project. He wants one import that works from an ordinary Python script.

The Claude Cookbook already packages its Claude Agent SDK research agent that way, as the module `research_agent/agent.py`. The main entry point for research queries is `send_query()`:

```python
from research_agent.agent import send_query

result = await send_query("What is the Claude Code SDK? Only do one websearch and be concise")
```

Three chores are handled for him automatically: showing activity while the agent runs, resetting context for new conversations, and rendering the final response as styled HTML. The module also carries a research system prompt that requires source URLs as markdown links grouped under "Sources:". When a question should build on the previous one, he adds `continue_conversation=True` to the call.